Two analysts at the same firm, on the same Claude plan, each sent about as many messages on Tuesday, yet only Priyanka ran out. She had been tallying messages in a spreadsheet to pace herself, and the count failed to predict it. A message count alone doesn't describe Claude usage, because several factors affect how much of a usage limit gets consumed. They include the length and complexity of the conversations, the features used, which Claude model the person is chatting with, and the effort level selected. To understand the gap, Priyanka can compare those factors with her colleague: how long and involved their chats were, which features each relied on, and which model and effort level each had picked. Settings > Usage in Claude shows her actual consumption for the current session.